**Am I right that Claude's Gmail connector can deal with junk mail too, like filters, spam and trash?**

That's right. The Gmail connector listed in the Claude marketplace has tools in each of those three areas:

- Filters: `create_filter` and `list_filters`
- Spam: `mark_message_spam`, `mark_thread_spam` and `unmark_message_spam`
- Trash: `trash_message` and `trash_thread`

Marking as spam and moving to trash each come in two forms, one for a single message and one for a thread, which is an entire email conversation. For taking the spam mark off again, `unmark_message_spam` works at the message level.